**Knowing when a session needs no more interrupts**

One interrupt may not settle a self-hosted Claude Managed Agents session after an unpause, so you need evidence that nothing restarted. Both acceptable outcomes require the `idle` status. In the first, no `session.thread_status_running` event has appeared since your most recent interrupt. In the second, the session hit its budget, shown by `budget_reached` in `stop_reason.type` on the latest `session.status_idle` event. Keep your workers and applications stopped until every session has passed.